A developer runs an engineering assistant that fixes bugs, hands subtasks to helper agents and writes design documents. It was tuned on a prior Opus model and is being moved to Claude Opus 5. He wants to review how long its replies and documents run and how far it goes beyond a ticket.

Claude Platform's "Prompting Claude Opus 5" guide covers differences from prior Opus models in six areas:

- response length and verbosity
- user-facing progress updates
- written deliverable length
- task scope and over-verification
- subagent control
- self-correction

Length appears twice, once for responses and once for written deliverables, so he reviews chat replies and design documents separately. Staying within a ticket relates to task scope and over-verification, and his helper agents relate to subagent control. He starts with this guide and follows it with Anthropic's general prompting techniques.